Parallelism works at two levels in the Picking the Right Model workshop's sweep over tau2-bench: each tau2 run uses `--max-concurrency 10`, and all cells (agent configurations) of all trials are launched at once as subprocesses by the sweep script. One component is held constant across cells, the simulated user, set by `--user-llm anthropic/claude-haiku-4-5`. That value follows LiteLLM's addressing pattern, `anthropic/claude-<id>`, used for the sweep's models. Anthropic's eval-audit-and-sweep skill specifies this wiring.